The link between a Claude Max, Ultra, or Team plan and a Claude Console organization, which delivers the plan's included API credits, is one-to-one. Each plan links to one organization, and each organization can receive credits from one plan. Subscribers can't change the linked organization themselves and must contact support to do so, so the right choice is the organization they plan to build in.